**Q: What do I actually need to give Claude before it can draw a process flowchart? Do I have to list every step and arrow myself?**

You don't need to spell out the steps and arrows. The required context is your procedure document, uploaded to the chat as a file, for example a PDF. Claude reads that document and identifies the structure of the procedure, its decision points and its flow logic, then uses those to map the process visually. Alongside the upload, describe the task in your message: say what the document covers and what you want to see, such as the whole system in one view.